One connection can make an organization the owner of many Slack workspaces in the beta Claude Tag API, which serves Claude Enterprise organizations only. For as long as the connection stays active, it covers every workspace in the company's group except those that another organization has connected. The group can't be found as an API resource, because the API assigns it no ID. Slack's name for this grouping of several workspaces under one company is Enterprise Grid.